Moving a chemistry-lab notebook agent from a command-line worker to Python, a developer starts adding an API key and argument parsing for session IDs to the container's startup file. Neither is needed.

In a per-session self-hosted sandbox for Claude Managed Agents (beta, header `managed-agents-2026-04-01`), the Python SDK entrypoint can be this small:

```python
import asyncio
from anthropic import AsyncAnthropic
from anthropic.lib.environments import EnvironmentWorker


async def main() -> None:
    async with AsyncAnthropic() as client:
        worker = EnvironmentWorker(client, workdir="/workspace")
        await worker.handle_item()


asyncio.run(main())
```

`AsyncAnthropic()` carries no credential of its own. Called without arguments, `handle_item()` picks up the `ANTHROPIC_*` environment variables that a spawn script (the host script that launches each sandbox) forwards, and it authenticates with `ANTHROPIC_WORK_SECRET`, the secret that Anthropic issues for the session. Running on that secret alone requires Python SDK 1.5.0 or later.